# Troubleshooting: dictation or the Cloud tab fails behind a TLS-inspecting proxy

**Applies to:** the Claude Code VS Code extension on a network whose proxy inspects TLS traffic. The fix needs extension version 2.1.307 or later.

**Symptoms.** Voice dictation reports `Dictation error: Couldn’t connect to the speech service`, or `Dictation error: WebSocket error:` on earlier versions. The **Cloud** tab shows `Couldn’t load cloud sessions`, `Cloud sessions could not be loaded` or `Cloud sessions could not be read right now`, and it might also show `Your organization's policy could not be checked`. Earlier versions show `Remote server is not connected` there.

**Cause.** Both features can fail until Claude Code trusts the proxy's certificate. To confirm this for dictation, run **Claude Code: Show Logs** from the Command Palette and check the newest `WebSocket error` line for a certificate error such as `unable to get local issuer certificate`. The log can also contain `an authority that Claude Code does not trust`.

**Fix.**

1. Ask your IT team for the proxy's root CA certificate as a PEM file.
2. Set `NODE_EXTRA_CA_CERTS` in the `env` block of `~/.claude/settings.json` to the file's full path, written without `~`:

```json
{
  "env": {
    "NODE_EXTRA_CA_CERTS": "/etc/ssl/certs/example-ca.pem"
  }
}
```

   Windows paths need each backslash doubled, as in `C:\\certs\\example-ca.pem`. When the window is connected to WSL, an SSH host or a dev container, both the certificate file and the setting go on that system.

3. Run **Developer: Reload Window**, then start a recording or open the **Cloud** tab. Click **Reconnect** if it appears.

**If the error returns.** Search the output of **Claude Code: Show Logs** for `NODE_EXTRA_CA_CERTS`. When Claude Code can't use the certificate file, the matching line states why.